A food truck owner has been named as a defendant in federal court, and a clinic student is unsure whether her client was formally served or agreed to waive service. She has three different numbers in her notes and cannot tell which belongs on the calendar.

The federal plausibility bands in Anthropic's legal-clinic plugin (Claude for Law School Clinics) show why the numbers differ. These rough windows put a federal civil answer at about 21 days after service, or 60 / 90 days if service is waived. The row cites FRCP 12(a) and says to confirm by service method, so her first step is to establish how service happened.

Should the team file a Rule 12 motion to dismiss in lieu of an answer under FRCP 12(b), the listed window is the same as the answer window. The plugin flags outliers only, and she does the counting.